**On Kubernetes, is deploying the renewed certificate enough, or do I have to bounce something? Context: Helm install of a Claude Enterprise MCP tunnel, server cert supplied by us, now signed by a new CA.**

A restart is the next step, and its purpose is to stop serving the old certificate. Run this in every cluster:

```bash
kubectl -n mcp-tunnel rollout restart deployment/mcp-tunnel
```

Then wait for two things: the rollout ends, and no old pod appears in the gateway pod list.

```bash
kubectl -n mcp-tunnel get pods -l app.kubernetes.io/component=gateway
```

Both commands assume the install is named `mcp-tunnel`. When every install serves the certificate from the new certificate authority (CA), test the tunnel with a tool call. The old CA gets revoked only after that test passes.